**Q: We ran two Claude models through the same eval and one scored well below the other. Can I quote that as the capability gap?**

Classify the failures per model first. When an eval hill-climb (iterating on a Claude-powered app against a fixed eval) compares models, look for failure modes that only one model triggers. One example is a tool-calling convention that your harness, the code that runs the eval, rejects from that model. Such a failure is a harness bug confounding the comparison. It isn't a capability difference.

Once the failures are sorted, report the gap twice: with those attempts included, and with them left out. The pair of numbers shows how much of the raw difference came from the harness.